While packaging his firm's design rules for Claude, an architect typed a title that ran to a full sentence: what the rules cover, who wrote them, and when they apply. It came to well over 100 characters.

That is too long for the `name` field of a custom skill in Claude. The field is required metadata in the YAML frontmatter at the start of skill.md, the core file of every skill. It holds a human-friendly name for the skill, with a maximum of 64 characters. A short label is enough:

```yaml
name: Brand Guidelines
```

His explanation of what the skill does and when to use it belongs in the separate, also required, `description` field. Skills are offered on the Free, Pro, Max, Ultra, Team, and Enterprise plans and need code execution enabled.